With no credential passed in code, an Anthropic SDK client searches five places for its Claude API credential and stops at the first match. It checks `ANTHROPIC_API_KEY`, then `ANTHROPIC_AUTH_TOKEN`, then `ANTHROPIC_PROFILE`, then the workload identity federation variables, and finally the active profile on disk. This credential precedence order applies to the C# SDK v13 client, the Go SDK v2 client (unchanged from Go v1) and `fromEnv()` in the Java SDK v3.